**An internal site that needs a client certificate used to open fine in Claude Desktop's built-in browser. Now it won't load there at all. What changed?**

Claude Desktop v5.11492.0 (2026-11-12) made a breaking change to this. The built-in browser and the preview panes began sending a client certificate only to sites that device management lists in `builtinBrowserClientCertificateHosts`. A site that requires a certificate stops loading in those panes until it is on that list, so ask your administrator to add it. Only machine-wide device management can set the key. For computers behind a proxy that asks for a client certificate on every site, the value to use is `*`.